To get a demo working before lunch, the developer of a chess-club ratings agent types the results service's API key into the first chat message: "Use this key for all requests." It seems temporary, since the message scrolls away.

On Claude Managed Agents it isn't temporary. User messages and system prompts are both unsafe for API keys, because a key written in either place persists in the session's event history.

The supported home for the key is a vault, a credential store that Anthropic manages. Saved as an `environment_variable` credential and attached through `vault_ids` at session creation, the key appears in the sandbox only as a placeholder and is substituted when the request leaves for an allowed host. Where vault credentials don't fit, as in self-hosted sandboxes, a custom tool works: the developer's own orchestrator holds the key, makes the call and returns `user.custom_tool_result`.